**Denying an IPv4 range on a network with its own NAT64 prefix in srt**

RFC 6052 lets the embedded IPv4 address sit in several positions, so the layout of a network-specific prefix, or of the local-use NAT64 prefix `64:ff9b:1::/48`, cannot be recognised from the address alone. Anthropic Sandbox Runtime (srt) leaves those undecoded, and users on such networks must list the translated ranges themselves: denying `10.0.0.0/8` also calls for `<prefix>::a00:0/104`. No extra entry is needed for 6to4 (`2002::/16`), the well-known NAT64 prefix (`64:ff9b::/96`), or IPv4-mapped, IPv4-compatible and IPv4-translated addresses, which srt's resolved-address check evaluates by their embedded IPv4.